**Q: When does a Claude Desktop settings file error on an SSH host call for replacing all of `/etc/claude-desktop-ssh`?**

Replacement is the last check. First rule out a contents-only problem, a file system problem that replacement can't fix (`/` or `/etc` on that file system or showing uid 65534, or a 9p share), and a compromised `/` or `/etc`.

After that, replace the folder if the details of `Couldn't start Claude Code on <host>` mention any of these:

* An owner, a mode, a symbolic link, or a file system
* That the file isn't a regular file
* A file or folder outside `/etc/claude-desktop-ssh`, apart from `/` and `/etc`

The reason is that another account may have been able to alter the folder's contents. Read the warning about lost turns beforehand, because it applies to this repair.